`memstore_...`, `mem_...` and `memver_...` are the ID prefixes of the three objects behind memory in Claude Managed Agents (public beta). A `memstore_...` ID names a memory store, which is scoped to a workspace and can be attached to sessions. A `mem_...` ID names a memory, one text file scoped to a store. A `memver_...` ID names a memory version, an immutable snapshot scoped to a single memory.